**Projects (in chat) and BAA coverage**

Projects in Claude Enterprise count as Eligible Services under versions of Anthropic's Business Associate Agreement (BAA) accepted after 12/2/25, once the Primary Owner has activated HIPAA compliance and accepted the BAA. That coverage is limited to projects in chat. Projects in other products are not covered, and this remains true even when members of the organization can access them.